While cleaning up a shared API wrapper, a developer at a call-center analytics company finds an extra request header with the comment "needed for huge transcripts." It dates from when the product ran on Claude Opus 4.6. He is moving everything to Claude Opus 5.6 and worries that deleting it will shrink how much text fits in a request.

Deleting it is the recommended step. Claude Opus 5.6 serves its full 1M token context window without a beta header. Messages API code migrating from Claude Opus 4.7 or Claude Opus 4.6 should remove any beta header that it sends for the 1M token window. After the cleanup, the transcript batches still have the full 1M tokens available on Claude Opus 5.6.